**`list_sessions(limit=1)` with `get_session_messages()`**

`list_sessions(limit=1)` and `get_session_messages()` work together in the Python Agent SDK to read the most recent session's messages. The first call returns a list of at most one session, the newest across all projects because no `directory` is given. If that list is non-empty, its `session_id` goes to the second call, and the loop prints each message's role (`type`) and identifier (`uuid`).

```python
from claude_agent_sdk import list_sessions, get_session_messages

sessions = list_sessions(limit=1)
if sessions:
    messages = get_session_messages(sessions[0].session_id)
    for msg in messages:
        print(f"[{msg.type}] {msg.uuid}")
```